**Can I keep `computer_20251124` when I move to Claude Sonnet 5.5?**

*My desktop automation agent uses the `computer_20251124` computer use tool. We call the Claude API directly, and a second deployment runs on Google Cloud. I figured tool versions carry forward to new models.*

This one doesn't carry forward on your platforms. Claude Sonnet 5.5 (`claude-sonnet-5-5`) doesn't accept the earlier `computer_20251124` tool on the Claude API or on Claude Models on Google Cloud (Google managed). Those are the two platforms named for this restriction, and your setup appears to use both. Plan to update the computer use part of each deployment during the migration, as this is one of the changes that can break code written for Claude Sonnet 5.